**Allowing URLs from named tools alone**

An agent's web_fetch tool can take fetchable URLs from a chosen set among the web_search and web_fetch tools' results. That set is a list of the contributing tools, with a minimum of 1 entry, a maximum of 128, and a distinct name on every entry. Shutting out every tool's results is done with the "none" variant, since a list with zero entries is rejected. Terraform users read this list through the Anthropic provider's `anthropic_beta_agents` data source, below `items.tools.agent_toolset_20260401.configs`, at:

```
web_fetch.url_sources.server_tool_results.only.tools
```